**Review** is step 3 of the **Import from Claude** wizard in Claude Desktop on third-party (3P). It follows the **Chats** step for claude.ai history and the **Claude & Code** step for local sessions, and it summarizes what will be added. Clicking **Import** in this step copies everything into the local session store.